**The `event:` and `data:` lines of the Managed Agents SSE stream**

The `event:` line and the `data:` line make up each message in the server-sent events (SSE) stream of a Claude Managed Agents session (beta `managed-agents-2026-04-01`), which is read from `GET /v1/sessions/$SESSION_ID/events/stream`. The first names the event type. The second carries a JSON object with `type`, an `id` that begins with `sevt_`, and `processed_at`.

```
event: session.status_running
data: {"type":"session.status_running","id":"sevt_...","processed_at":"..."}
```

Some event types add fields to that JSON: `agent.message` has `content`, and `session.status_idle` has `stop_reason`.